Customer-managed encryption keys (CMEK) limit what Claude Fable 5.2 and Claude Mythos 5.2 support. In a CMEK organization, structured outputs aren't available for either model, and that covers strict tool use as well as JSON outputs. Remove `strict: true` and `output_config.format` from requests you migrate. To obtain a tool call, keep `tool_choice` at `auto` and name the tool in the instruction. Your own code then validates the tool input and the output.